The Claude API's Delete a Telemetry Destination endpoint, `DELETE /v1/organizations/telemetry_destinations/{destination_id}`, ends span delivery to one destination only. Once the deletion goes through, the API no longer sends spans there. Workspaces that the deleted destination covered keep exporting their spans to every other destination that also covers them. For example, if destinations A and B both cover a workspace and A is deleted, B continues to receive that workspace's spans.